Complexity left over after applying Anthropic's large-codebase patterns for Claude Code calls for judgment particular to a company's own codebase, tooling and organization, even though Anthropic said on May 14, 2026 that the patterns had worked for many customers. For that step of turning general patterns into specific requirements, engineering teams can get direct help from a group inside Anthropic, the Applied AI team.